# How to process model preferences and context requests in an MCP client

These steps are for maintainers of a Model Context Protocol (MCP) client that already supports Sampling, where servers request LLM completions through the client. The feature is deprecated as of protocol version `2026-07-28`, and new implementations SHOULD NOT adopt it.

Suppose a server sends these model preferences:

```json
{
  "hints": [{ "name": "claude-3-sonnet" }, { "name": "claude" }],
  "costPriority": 0.3,
  "speedPriority": 0.8,
  "intelligencePriority": 0.5
}
```

1. **Read the hints in order.** The server favors Sonnet-class models and would fall back to any Claude model.
2. **Map across providers if needed.** A client MAY substitute an equivalent from another provider. With Gemini available and Claude unavailable, `claude-3-sonnet` might become `gemini-1.5-pro` because the capabilities are similar.
3. **Weigh the priorities.** All three run from 0 to 1. Raising `costPriority` leans toward cheaper models, raising `speedPriority` toward faster ones, and raising `intelligencePriority` toward more capable ones. This server cares most about low latency, has moderate capability needs and is less concerned about cost.
4. **Select the model.** Clients SHOULD respect hints, but the decision belongs to the client.
5. **Inspect `includeContext`.** `"none"` requests no additional context, `"thisServer"` requests context from the server making the call, and `"allServers"` requests it from all connected MCP servers. The latter two values are deprecated in `2026-07-28`.
6. **Decide how much context to attach.** The client MAY modify or ignore `includeContext` and need not inform the server. If honoring it in a given request would mean sharing sensitive information with a server, the client can constrain its response accordingly.